# Design review: a homemade spend cap for Managed Agents

**Proposal.** A service runs multiagent sessions on Claude Managed Agents (beta, header `managed-agents-2026-04-01`). To hold each session to $5, a worker would fetch usage every few seconds, add up `list_cost` across the session's threads, and stop the session when the sum passes the limit. `list_cost` is consumption priced at public list rates.

**Comment 1: let the platform enforce the limit.** Set a session budget instead of polling and stopping the session yourself. A budget is a hard cap at public list rates. Consumption is priced continuously, and once list cost reaches the cap, each thread is paused before its next model request. The budget amount is in cents, so $5 is `"500"`.

**Comment 2: the sum is the wrong number.** Each thread's `usage` does carry `list_cost` and `active_seconds` (`listCost` and `activeSeconds` in Java and PHP; `ListCost` and `ActiveSeconds` on `Usage` in C# and Go). However, thread values omit the session's running-time cost, and each is rounded separately. Their total won't exactly match the session's `list_cost`, which is the authoritative figure.

**Comment 3: reporting needs no polling loop either.** Read `session.usage` events from the session stream, or find them later in the event history. Each holds the cumulative `usage` object, along with `budget` when the session has one.

**Comment 4: expect updates at idle transitions.** `session.usage` does not arrive at regular intervals. One comes immediately before the session goes idle, regardless of the stop reason, and one comes when a thread pauses at the budget.

**Requested changes.** Remove the worker, set a budget, and record the session-level `list_cost` from `session.usage`.